The Claude Compliance API distinguishes two gaps in what it knows about an organization's earlier Cowork OpenTelemetry export endpoint. When an endpoint was set but its value is not recorded, the marker is `<redacted>`. When it is not recorded whether an endpoint was set, the marker is `<unavailable>`. Either marker can appear in the `previous_otlp_endpoint` field of an `org_cowork_otlp_settings_updated` activity.